An allowlist of Anthropic's IP blocks gives an Inference hooks AI security server less exposure, and that is the limit of what it does. Inference hooks, offered only to Claude Enterprise organizations, send signed requests from `160.79.104.0/21` and `153.61.216.0/21` to the HTTPS service that you run to return verdicts. Other Anthropic egress traffic, unrelated to Inference hooks, leaves from those blocks too. Keep signature verification in place on the server even after the network filter is active.